# Forum thread: a gateway that wants a static key in its own header (self-hosted Claude Managed Agents)

**Question.** Our internal model gateway issues one long-lived key and reads it from `X-Gateway-Key`, with no prefix. Can a self-hosted Claude Managed Agents server send that?

**Answer.** It can. Select the `gateway` provider, since the gateway settings do nothing under the others, and then pick a credential supplier. `inference.credentials.supplier` has three values, and each one requires further settings:

- `env` sends one long-lived key and needs `inference.credentials.env.var`.
- `azure` sends Microsoft Entra ID tokens issued to the server's own Azure identity and needs `inference.credentials.azure.scope`.
- `oauth_exchange` sends short-lived tokens and needs `inference.credentials.assertion.url` plus `inference.credentials.assertion.auth.type`.

Yours is the `env` case:

```yaml
inference:
  provider: gateway
  gateway:
    url: https://gateway.example.com/messages
    format: anthropic-messages
    model_map:
      "<model ID that agents name>": "<ID that the gateway expects>"
  credentials:
    supplier: env
    env:
      var: GATEWAY_KEY
    send_as:
      header: X-Gateway-Key
```

The `url`, `format`, `model_map` and `supplier` entries are all mandatory, and none has a default. `GATEWAY_KEY` is the name of a variable in the server's environment. The key itself is that variable's value and stays out of the file.

**Follow-up.** Do I need to blank out `Bearer`?

**Answer.** No. `inference.credentials.send_as.scheme` defaults to `Bearer` only while `inference.credentials.send_as.header` is `Authorization`, which is the default header. Under `X-Gateway-Key`, the default is no scheme, so the key travels alone. Set the scheme if your gateway expects a leading word.

**Follow-up.** What changes if we move to Entra ID later?

**Answer.** Switch the supplier to `azure` and set the scope to your gateway app registration's application ID URI or application ID, with `/.default` at the end.